Reviewing its own test harness, a restaurant point-of-sale vendor notices that runs the harness discarded were scored as failures, making its lead-plus-helper coding setup look worse.

Anthropic's October 21 to 23, 2026 coding benchmark on Claude Managed Agents had the same effect. Claude Opus 5.5 with Claude Haiku 5.5 subagents and a delegation prompt passed 4.2 percentage points fewer attempts than Claude Opus 5.5 alone at `medium` effort. The evaluation voided an attempt when it could not confirm its safety checks saw every step, and counted it as a failure. Voided attempts fell only on subagent configurations: 72 of 2,010 with the prompt, 57 of them in one run.

Excluding safety-stopped and voided attempts on both sides, the gap was 1.7 points fewer (interval 4.4 fewer to 1.1 more). Part of the loss, but not all, came from evaluation rules. The vendor should report both scorings.